**For my debugging logs, I'd like to print which server-side calls in a Claude `tool_use` response haven't run yet. How do I work that out?**

Match IDs. A waiting call is a `server_tool_use` or `mcp_tool_use` block that has no result block, and nothing else in the Messages API response marks it. Once a server tool has run, its result block, such as `web_search_tool_result`, holds the call's `id` in `tool_use_id`. So a call with `id` `srvtoolu_01HxbWnMRmbWyMfUtJKC45rA` is waiting when no result block carries that value in `tool_use_id`.

Programmatic tool calling gives the same shape another meaning. There, a `code_execution` call without a result has already started and is paused until you send `tool_result` blocks, so label it as paused rather than not yet run.